Under the title "Model IDs and versioning", Claude Platform explains how three ways of referring to a Claude model work: model IDs, aliases, and pinned snapshots. The page lives at https://platform.claude.com/docs/en/about-claude/models/model-ids-and-versions. Model IDs can differ by platform, as Claude Fable 5.1 shows: it is `claude-fable-5-1` on the Claude API and Microsoft Foundry, `anthropic.claude-fable-5-1` on Amazon Bedrock, and `global.anthropic.claude-fable-5-1` on Amazon Bedrock (bedrock-runtime). A developer unsure about any of the three concepts can read about it there.